**Handover briefing: what an Amazon EKS operator owns with `cma-sandboxes`**

You are taking over a cluster that runs self-hosted Claude Managed Agents, a beta feature. Anthropic's `cma-sandboxes` Helm chart starts a separate pod, called a sandbox, for each agent session. This briefing separates what the chart already does from what is left to you.

**Already in place**

- *Outbound filtering.* The network policies open the public IPv4 internet to sandboxes. They close private address ranges, the cloud metadata server and every address listed in `egress.clusterCIDRs`.
- *A locked-down container.* The published image holds `bash`, `curl`, `jq` and the `ant` CLI on Alpine Linux. The chart runs it as a non-root user on a read-only root filesystem, which means agents can't add packages mid-session.

**Not available on this cluster**

The `fqdnGke` egress mode, a per-host allowlist, exists only on GKE with Dataplane V2. EKS runs the default mode and has no other. Plan around the consequence: an agent hit by prompt injection can send what it reads to any address its sandbox can reach.

**Yours to handle**

- *Node ports.* Ports that the cluster's nodes themselves listen on fall outside the network policies, on EKS as on every other cluster. Node isolation is your responsibility.
- *Extra tools.* When a team asks for Git or Python, build the dispatcher image and the sandbox image from the repository at the release's tag. Publish them in your registry as `cma-dispatcher` and `cma-sandbox`, tagged with the chart's version, then set `image.registry` to that registry. Where digests are pinned, substitute those of your own images.